Limiting what an MCPB-packaged local MCP server can touch is the job of its tool handlers, because the process has all the privileges of the user who runs it. The manifest cannot restrict filesystem access, network access or processes. Guidance on enforcing those boundaries in code is in `local-security.md`, a file of the `build-mcpb` skill in the `mcp-server-dev` plugin. An author looking for a manifest setting will find none, since MCPB has no `permissions` block.